**The `type` browser action**

`type` belongs to the browser toolset of the Claude Messages API, and it types a literal string at the current focus. The input object is `BrowserTypeInput`, whose `text` field is a string holding the text to type. The call appears as a `BrowserTypeToolUseBlock` with `name: "type"` and `toolset_name: "browser"`. A minimal input looks like this:

```json
{ "text": "hello world" }
```